Creating, sending or filing something through a legal connector is treated differently from searching, fetching or listing. Tools of the first kind are write tools, and each needs an explicit client-side confirmation prompt, a fact that the provider should put in the tool descriptions of its MCP (Model Context Protocol) server. The preferred tool set leans toward the second kind, the read operations. Anthropic sets out this preference for "read-heavy tools" in CONNECTORS.md, the connector guide for the Claude for Legal plugins.